After registering a new target for her organization's telemetry, Marisol, a site reliability engineer at a streaming startup, wants her Go deploy job to try it out. She was about to hand-write an HTTP request for this.

Anthropic's Go SDK already has the call. `client.Organization.TelemetryDestinations.Test` tests a telemetry destination by sending POST /v1/organizations/telemetry_destinations/{destination_id}/test. Although the request is a POST, the method takes no params struct. Its only arguments are the context and the destination ID as a string.

```go
result, err := client.Organization.TelemetryDestinations.Test(ctx, destinationID)
if err != nil {
	return err
}
```

The return values are `(*anthropic.TelemetryDestinationTestResponse, error)`. That response type is specific to `Test`, so Marisol's `result` is not the `*anthropic.TelemetryDestination` that `Get` returns for the same ID.